**Q: Which Claude Desktop on 3P sessions read Claude Code's `autoMode` settings? My personal entries work in Code sessions but not in tasks.**

That difference is expected. The `autoMode` entries tune the Auto mode safety classifier, and the two session types read them from different places.

Tasks read the Claude Code managed settings on the device. They don't get `autoMode` entries from server-managed settings, and they don't read the user's `~/.claude/settings.json`.

Local Code sessions read the device's managed settings too, unless server-managed settings or a Claude apps gateway's `code` settings take priority. They also read `autoMode` entries from the user's own `~/.claude/settings.json`. To draft those personal entries, run `/auto-mode-setup` in a local Code session.